Knitters are reporting that a pattern-resizing app got worse after its instructions were rewritten, though a few say they prefer the new output. The developer wants a quick way back, and then a fair comparison.

Agent versioning in Managed Agents (beta) on Claude Platform allows both. Each update that changes an agent, the persisted configuration, creates a new immutable version, so a regression can be rolled back and versions can be A/B tested side by side. A session names its version through the object form of the `agent` field, shown here in Python:

```python
old = {"type": "agent", "id": agent_id, "version": version_before}
new = {"type": "agent", "id": agent_id, "version": version_after}
```

Starting sessions with `old` restores the earlier configuration, and splitting sessions between `old` and `new` compares the two. None of this works if the app calls `agents.create()` fresh on every run; it depends on reusing one agent.